An untracked edit in a redlined Word document is easy to make by accident, and the accepted view won't reveal it. Catching one means comparing the edited file with the original and flagging any changed text that lacks a surrounding `<w:ins>` or `<w:del>`. The option `--author "<the name you redlined under>"` does this, provided `--original` is also given. It belongs to the validator in Anthropic's docx skill, run as `python scripts/office/validate.py out.docx --original doc.docx`, which also performs XSD checks and can fix common issues with `--auto-repair`.